Ten turns into a coding session on Claude Managed Agents, an operator decides the agent should stop touching test files. Rewriting the agent's `system` field is not an option, since that field is fixed for the session's duration. The new rule can still be delivered as a system instruction that covers the current turn and all turns afterward. On models that support mid-conversation system messages, the mechanism is a `system.message` event sent to the session.